Role-based access in Claude Enterprise rests on four roles: Primary Owner, Owner, Admin and User. A member's role sets that member's baseline permissions. Enterprise plans also have custom roles, which are assigned to groups and control feature access group by group. Assigning admin roles is one of the items to finish before launching Claude to the organization.